Compare two self-hosted Claude Managed Agents deployments whose dynamic workflow runs (beta) both often near 128 simultaneous workflow agents per server. Each one should give every server 4 vCPUs. One of them needs 8 GiB of memory per server and the other needs 9 GiB. Workflow agents, the agents started by a script that an agent wrote, are equally numerous in both. What accounts for the additional 1 GiB in the second deployment is that it uses the Files API.